**Step 7 of `data-consolidate`: count in code**

The `data-consolidate` skill in Anthropic's Claude for Manufacturing plugin joins a plant's exports and connector data into one dataset. Step 7 of its workflow tells Claude to count in code every figure that the data quality report states and to put it in the figures block, described in `../../shared/computed-figures.md`. The figures covered are rows in, rows joined, matched exactly, matched after normalization, rows awaiting a proposed fix, records per mismatch class, rows per integrity flag, and actuals rows flagged `probable_standard`, the flag for run hours that look like a posted routing standard.